Far fewer turns to finish a task, and more complete apps from the very first prompt, covering edge cases that earlier models left out: these were the two findings that Base44's team noticed when it tested a new Claude model on its vibe-coding platform. The model was Claude Fable 5, and Anthropic reported the findings in a customer story dated July 15, 2026.